**Turning off a tool on a file-managed agent**

Disabling web search for a Claude Managed Agents agent defined in `agents/summarizer.md` starts in the file's frontmatter:

```yaml
tools:
  - type: agent_toolset_20260401
    default_config: {permission_policy: {type: auto}}
    configs:
      - {name: web_search, enabled: false}
```

Syncing the edited file gives the agent a new version, and resources that reference it are brought up to date in that run with no second pass. Edit, then sync again, is the update procedure for every resource managed by the Anthropic CLI's `ant apply` (2.18.0 or later).